Wei, a backend developer whose SSH key has a passphrase, started `claude --worktree api-cleanup` after a week away. No prompt appeared, and the new checkout lacked commits that colleagues had merged to `main` since then.

This follows from how Claude Code handles the default `"fresh"` base, under which a worktree (a separate checkout) branches from the remote's default branch. To keep `origin/HEAD` current, Claude Code fetches the default branch when the repository hasn't been fetched in the last 24 hours. If that fetch fails or times out, the worktree starts from the locally cached ref.

The fetch never pauses for terminal input. When git or ssh would ask for a password, a key passphrase, or confirmation of a new SSH host, Claude Code counts the fetch as failed. Wei's passphrase caused exactly that, so he got the cached ref. Running `git fetch origin` himself before creating a worktree updates that ref.